**Questions and answers: deploying Claude across a university**

*What does Anthropic offer to a whole institution?*
The plan is called Claude for higher education. It is a comprehensive, university-wide plan that includes students, faculty, and staff, and institutions are asked to contact Anthropic's Education team about it. Anthropic says Claude helps with research, with teaching and learning, and with running operations and student support systems more effectively.

*What does Anthropic say about student data?*
Its higher education page states that Claude meets the compliance requirements higher education institutions have for student data. Anthropic says it only uses data to train or improve its models when given permission, and that its security standards are designed to meet institutional compliance needs.

*Can administrative offices use it?*
Anthropic says institutions can deploy Claude across departments with the security and compliance controls they need. It cites reviewing transcripts, building budgets, and drafting policy and onboarding communications as examples of administrative work.

*Can Claude be built into campus systems?*
The Claude Developer Platform serves that purpose. Through the Claude API, faculty developers and university IT teams can integrate Claude into custom applications and existing workflows, including research tools, course platforms, and campus systems.

*What has Anthropic committed to?*
It states three commitments to responsible AI in higher education: ensuring equitable access, protecting privacy and ensuring security, and providing transparency. Equitable access means partnering with institutions to reach all students regardless of background, and transparency means honestly sharing what Claude can and can't do. Anthropic also says AI can fundamentally transform education for the better only if educators and institutions lead the charge.